A site reliability engineer watches Claude pull error rates from Datadog in an incident channel. The commands Claude ran contain no API key, yet they succeed, while a call to another vendor's host fails. She wants to know what explains both results.

The answer is Agent Proxy, a component of Claude Tag. Claude does channel work in an isolated sandbox, and connector credentials are injected by Agent Proxy at the network boundary, outside that sandbox. A request that matches a connector's allowed websites passes with the credential attached, which accounts for the working Datadog calls.

A request to a host that hasn't been allowed is blocked, not sent. When Agent Proxy blocks a request because nothing allows the host, Claude says so in the thread and names the host. An admin can then allow it, using a connector if the host needs a credential.